**Is the new test file a sign of a bad prompt?**

A developer on a birdwatching log app asked Claude Sonnet 5.5 to add a filter for sighting dates. The diff held the filter, plus a test and a short documentation update in the project's usual style. Suspecting a misconfiguration, the developer lowered the effort level, which controls how much the model thinks, and still saw some extras.

Nothing is broken. Claude Sonnet 5.5 tends to add tests, documentation, and small supporting files that fit the repository's conventions, even when nobody asks for them. It does so at every effort level, and more at higher effort, which explains why a lower level didn't end the habit. The requested change, here the date filter, stays close to what was asked. Most teams will welcome the additions, and those that don't can limit them with a system prompt instruction.